To find out programmatically whether the Compliance API is switched on for an organization, read that organization's Compliance Settings through the Claude API. A GET request to the path `/v1/organizations/compliance_settings` fetches them, and the returned `state` reports enabled or disabled. This operation is named Get Compliance Settings.